# How to Audit Prompts with Claude Code's `prompt-audit` Command

Claude Code ships with the Claude API skill, and that skill includes a command named `prompt-audit`. It reads the prompts and the request code in a project and reports what was written for a different model than the one you target.

**Step 1: Start Claude Code and run the command.**

```text
$ claude
> /claude-api prompt-audit
```

**Step 2: Read the findings.** They cover code as well as prose. Run against a support-desk project targeting Claude Opus 5, the command produced 10 findings and highlighted three:

- The request code used `budget_tokens`, which returns a 400 on Claude Opus 5. The command rated this an outage and the other findings quality issues.
- The prompt contradicted itself twice. One line said to confirm before every refund while another said to process every eligible refund immediately, and a single line demanded both a complete recap and a three-sentence maximum.
- A `<scratchpad>` combined with "reason step by step" fought the model, because that reasoning control is now a request parameter and no longer belongs in prose.

**Step 3: Review the diff.** The command proposes its edits as a patch and also names what it chose not to touch. In the support-desk case it left the refund window, the tone requirement, and the quality bar as they were.

**Step 4: Widen the check.** Tool descriptions and skills tend to carry the same stale patterns, so audit them against the current model too.

**Step 5: Repeat.** Run the audit again whenever you change models.